Too much text in a request's PDFs makes the Claude Messages API refuse the request with a 400. The same refusal occurs when cited documents and web search results in the request could be divided into more sentences than the API allows. Cutting down the amount of text sent resolves either problem, and the response body's `error.details.error_code` reads `document_text_limit_exceeded`.